After a day of back-to-back calls, a field salesperson still faces two chores: typing deal updates into the system and writing follow-up notes. Shahboz Ibragimov, a business development representative on Anthropic's Japan team, split these between two agents in the Nakama, his fleet of scheduled agents on Claude Managed Agents, where each agent has one clear job.

His October 2026 article describes both. Shoudan ("opportunity") reads recent customer interactions and pushes updates into Salesforce, so opportunity records stay current without manual data entry. Nokori ("what remains") runs at the end of the day. It scans his calendar, reads the meeting transcripts attached there, summarizes each meeting, and drafts the follow-ups. Nokori writes those drafts from the fleet's shared knowledge base, a memory store that all of the Nakama's agents read and write.